**`stop_reason` values other than `pause_turn` beside an unfinished server call**

`stop_reason` guides the next step when a Claude Messages API response has a server tool or MCP connector call with no result. For `tool_use`, answer the response's `tool_use` blocks in a single `user` message. A first result may be a running result (the async call is in progress), and late results of earlier calls can join it. Don't hold a wait call. For a value that is neither `tool_use` nor `pause_turn`, such as `max_tokens`, leave the response out of `messages`.